Yesterday Devin, a mobile developer, typed an `export` line for `API_TIMEOUT_MS` in his terminal and then ran Claude Code. Today he opened a fresh window, launched `claude` again, and the value was gone.

That is how shell variables behave: a value assigned in the shell lives as long as that terminal session and no longer. Devin wants it present on every run, so a Claude Code settings file suits him better. Claude Code reads the `env` block straight from the file, which means the value takes effect each time `claude` starts, whichever way it was launched.

He puts this in `~/.claude/settings.json`, his personal file for all projects:

```json
{
  "env": {
    "API_TIMEOUT_MS": "1200000"
  }
}
```

The shell approach remains handy when he wants a value for a single terminal session only.